**Q: How do I color a UMAP by the cleaned-up antibody signal from totalVI, one panel per marker?**

The totalVI CITE-seq reference in the scvi-tools skill of Anthropic's Bio-Research plugin looks up each protein's column position with `adata.uns["protein_names"].index(protein)`, then colors `sc.pl.umap` by that column of `adata.obsm["protein_denoised"]`, the matrix of denoised protein values. Each protein gets its own subplot. The example covers five surface proteins: CD3, CD4, CD8, CD19 and CD14.

```python
import matplotlib.pyplot as plt

proteins_to_plot = ["CD3", "CD4", "CD8", "CD19", "CD14"]

fig, axes = plt.subplots(1, len(proteins_to_plot), figsize=(4*len(proteins_to_plot), 4))
for ax, protein in zip(axes, proteins_to_plot):
    idx = adata.uns["protein_names"].index(protein)
    sc.pl.umap(
        adata,
        color=adata.obsm["protein_denoised"][:, idx],
        ax=ax,
        title=protein,
        show=False
    )
plt.tight_layout()
```